**I put a custom `@` autocomplete command in my project's Claude Code settings. Nothing changed and there's no error. Wrong file?**

The file is fine: `fileSuggestion`, the key that runs your own command for `@` path suggestions, is allowed in user, project, local, and managed settings alike. The thing to look at is the status line and file suggestion gates. While those gates apply, Claude Code does one of two things: it turns the command off, or it runs only a value from managed settings, which are the ones your organization deploys. In both cases it passes over your own value and prints no warning, so the absence of an error doesn't show that your command ran.